**What fields should I expect in the JSON when a Managed Agents memory store lookup on Amazon Bedrock succeeds?**

The example 200 response from the beta endpoint `GET /anthropic/v1/memory_stores/{memory_store_id}` has eleven top-level fields: `id`, `archived_at`, `backend`, `created_at`, `created_by`, `description`, `metadata`, `name`, `resource_arn`, `type` and `updated_at`.

Three of them are nested objects in that example: `backend`, `created_by` and `metadata`. The `created_at` and `updated_at` fields hold timestamps such as `"2026-03-15T10:00:00Z"`. The `id` is `"memstore_01Wf3kQ8tZxB2mVr7HcJ4aNd"`, the `name` is `"User Preferences"`, and the `description` reads `"Per-user preferences and project context."` The object as a whole is a `BetaManagedAgentsBedrockMemoryStore`.